**`--plugin-dir` in Claude Code**

`--plugin-dir` loads a plugin for one Claude Code session. Someone who has been sent a plugin passes the flag when starting Claude Code from the shell:

```bash
claude --plugin-dir ./deploy-helper
```

The path can be a clone of the plugin's git repository, the unzipped folder, or the `.zip` file itself, so unzipping first is optional. This suits a plugin that was shared directly, without being listed in a marketplace, the JSON catalog used to install plugins by name.